**True or false: five claims about Claude Platform releases from December 2026**

**1. Any company on Claude Platform could start offering Enterprise Frontier Safeguards to its customers.**
False. The December 17, 2026 release let approved companies offer Enterprise Frontier Safeguards (EFS), and only to their own eligible customers. Offering EFS was in beta.

**2. A developer could build an app for signing in with Claude without asking for access.**
True. As of December 16, 2026, the app could be created directly in the Claude Console. Testing allowed up to 10 test users, and publishing sent the app for review. The feature was in beta, and it let people use their Claude account to sign up or sign in from a developer's connector, app, or website.

**3. Tag-based cost reports count only activity inside projects.**
False. The tag breakdown added to the Usage and Cost Analytics API on December 16, 2026 spans projects and the chats and sessions outside them. A tag can be something like a cost code. The capability was in beta for eligible Claude Enterprise organizations.

**4. Prompts sent to the OpenAI-compatible endpoint can reach a telemetry destination.**
True, when the destination is set to Full content, in which case it receives responses as well. On December 15, 2026, API tracing, the Claude API's export of OpenTelemetry spans, was extended to `POST /v1/chat/completions`. These requests produce an `anthropic.chat.completions.create` span.

**5. Deleting a project through the Compliance API leaves chats untouched.**
False. The Compliance API gained deletion of projects in the new projects experience, and of their files, on December 11, 2026. Such a deletion also removes the project's remote sessions, and that can affect chats that continue in them. Anything that must be kept should be exported first.